Missing patches, misconfigurations and vulnerabilities can be both detected and repaired autonomously, with IT operations and security brought together on a single platform. That claim is made in the Claude Marketplace for Tanium Cloud, an endpoint security and management product, whose listing includes it among the things that customers can do.